A trivia-night generator gets a reply back from Claude and needs the wording for a projector slide. Its author looked for one string on the reply object and found a collection of blocks instead.

In the Claude API C# SDK, `response.Content` holds content blocks, and the words are in the `.Text` of those that are `TextBlock`. There are two ways to reach them. The LINQ route, which needs `using System.Linq;`, unwraps each block's `.Value` and keeps only text blocks:

```csharp
foreach (var text in response.Content.Select(b => b.Value).OfType<TextBlock>())
{
    Console.WriteLine(text.Text);
}
```

The loop route asks each block whether it is text and skips any that are not:

```csharp
foreach (var block in response.Content)
{
    if (!block.TryPickText(out var text)) continue;
    Console.WriteLine(text.Text);
}
```

Here `response` is the result of `await client.Messages.Create(...)`. Either loop prints the text and passes over non-text blocks.